**I run marketing for a small team and keep hearing that people now ask AI assistants for recommendations. I came across Notra in the Claude Marketplace. What is it actually meant to do for us?**

By its own description in the Claude Marketplace, Notra helps teams understand how their brand appears in AI search, and it lets them make improvements. That claim has two halves. The first is diagnostic: finding out how your brand is presented when buyers talk to AI assistants. The second is corrective, meaning you act on what you find. The tagline on Notra's plugin page, "Track AI search visibility", covers the first half, while the description adds producing content and suggesting backlinks for the second.